**Q: I'm new to Claude Platform. My service already gets an OIDC token from our identity provider. How does that turn into something the Claude API accepts?**

The feature for this is Workload Identity Federation (WIF). Your workload trades the OIDC JWT issued by your identity provider for a short-lived Anthropic access token. The trade is a call to `POST /v1/oauth/token` with a JSON body that uses the `jwt-bearer` grant defined in RFC 7523, and your JWT travels in that body as the `assertion` field.

If you use the Anthropic SDK, you don't need to write this call yourself. The SDK assembles the exchange request from environment variables, including `ANTHROPIC_FEDERATION_RULE_ID`, `ANTHROPIC_ORGANIZATION_ID`, and either `ANTHROPIC_IDENTITY_TOKEN_FILE` or `ANTHROPIC_IDENTITY_TOKEN`.